Automation and people authenticate differently when Terraform manages Claude API resources through the beta `anthropics/anthropic` provider. Someone typing commands signs in with `ant auth login`. A pipeline sets `ANTHROPIC_PROFILE` to the name of a Workload Identity Federation profile. Only when both routes are unavailable does an API key come into play. Writing that key, or any token, into the provider block is a mistake, since it would then be contained in a saved Terraform plan.